A consultant named Tomás automates admin work for several clients. One client wants a script that rolls out a company Plugin to its staff, and Tomás wonders whether the same script will run for all of his clients.

It depends on the kind of organization each client has. The Plugins API, including the Set Plugin Installation Setting endpoint (`POST /v1/organizations/plugins/{plugin_id}/installation_settings/{target}`), is open only to Claude Enterprise organizations. Two kinds of organization are excluded. Claude Platform organizations, meaning those on the Claude Console, cannot use it. Organizations with HIPAA readiness enabled cannot use it either.

Before reusing the script, Tomás checks each client against those conditions. It fits a client that is a Claude Enterprise organization without HIPAA readiness enabled. A client whose organization is a Claude Console one has no access to this API.